**Q: First time doing this. Where in Claude Desktop do I tell it to use our company's LLM gateway, and what do I fill in?**

In Claude Desktop on third-party (3P), open **Developer > Configure Third-Party Inference…**. In the **Connection** section, set **Inference provider** to **Gateway**, then complete the **Gateway credentials** card:

- **Credential kind**: **Static API key** or **Helper script**.
- **Gateway base URL**: your gateway's address, without `/v1` at the end.
- **Gateway API key**: for a static key, enter it here, or a placeholder if your gateway has none.
- **Helper script**: for that kind, the absolute path to your credential helper.
- **Gateway auth scheme**: **Bearer** (the default) or **x-api-key**.

Single sign-on has its own setup that replaces these steps.